`output_config.format` is the optional field of the Claude Messages API that specifies Claude's output format with a schema, a feature called structured outputs. Its value is an object with two fields: `type`, set to `"json_schema"`, and `schema`, which holds the JSON schema of the format. In a request-body fragment:

```json
{
  "output_config": {
    "format": {
      "type": "json_schema",
      "schema": {
        "type": "object",
        "properties": {"ticker": {"type": "string"}},
        "required": ["ticker"]
      }
    }
  }
}
```